**Q: `the server answered 535` from self-hosted Managed Agents mail. Fix?**

Correct the mail credentials. When a self-hosted Claude Managed Agents server shows `the server answered 535`, the value to fix is `mail.username` or the mail password, which you supply through the `CMA_MAIL__PASSWORD` environment variable. Check both, update whichever is wrong, and restart the server.

While you edit, keep the two set together. Leaving a username with no password leads to `mail.username is set and the mail password is not`, and the reverse has its own error. You can find the 535 message in the server log, and the `check-mail` command displays it as well.